**formio-api**

formio-api is the API reference skill in the Form.io plugin for Claude. Its Claude marketplace description calls it comprehensive: it covers every endpoint in the Form.io API Postman collection. Those endpoints span four scopes, which are platform admin, project admin, runtime/end-user and PDF. The skill sits in the plugin's library next to formio-actions, formio-application and the Angular skills.